**Glossary: terms you meet when creating API keys on Claude Platform**

**Developer API key.** The secret that an application sends with each request in order to call Claude. You create it in the Claude Console. Other authentication methods use no key at all, so keys are best kept for tools that require one and for servers with no identity provider available.

**Admin API key.** A separate kind of key whose job is managing an organization. Calling Claude is the Developer API key's job.

**Key type.** One of three categories of Developer API key: personal, service account, or legacy workspace. The type settles three questions: who the key acts as, where it works, and when it stops working.

**Linked account.** The setting at creation that picks the type. Selecting yourself gives a personal key, and selecting a service account gives a service account key.

**Not linked.** The **Linked account** choice that yields a workspace key. Such a key is legacy and is valid only in the workspace where it was made. For new integrations, tie the key to a person or a service account, so that it cannot outlive its owner.

**Scope.** The reach of a personal or service account key, which is either a single workspace or the organization. With organization scope the key is usable in several workspaces, and for that reason each Claude API request has to say which workspace it is for.

**Never.** The expiration choice intended for keys that live in a secrets manager and that you rotate yourself.

**Maximum expiration policy.** An organization-level limit on key lifetime. Where one exists, the Console removes **Never** from the choices and holds presets and custom dates to the maximum.